**Ultrareview needs feature-flag fetching**

Ultrareview, Claude Code's research preview cloud code review started with `/code-review ultra`, depends on feature-flag fetching, the step in which Claude Code retrieves its feature flags. Claude Code skips that fetch when you set an environment variable such as `CLAUDE_CODE_DISABLE_NONESSENTIAL_TRAFFIC`. With such a variable set, the requirement isn't met. That variable is one example, and other environment variables can have the same effect.